**Q: I'm building a little meeting bot with the Zoom Windows Meeting SDK and I'd love it to print what people type and say hello back. What does that look like?**

The Zoom plugin's chat example covers both directions. Incoming messages arrive in `onChatMsgNotification`, where `chatMsg->GetSenderDisplayName()` and `chatMsg->GetContent()` are printed through `std::wcout`. For setup, it gets the controller with `meetingService->GetMeetingChatController()`, registers the listener with `SetEvent(new ChatEventListener())`, and sends a wide-string message to `L"everyone"` using `SendChatTo`.

```cpp
class ChatEventListener : public IMeetingChatCtrlEvent {
    void onChatMsgNotification(IChatMsgInfo* chatMsg) override {
        std::wcout << L"[CHAT] From: " << chatMsg->GetSenderDisplayName()
                   << L", Message: " << chatMsg->GetContent() << std::endl;
    }
};

IMeetingChatController* chatCtrl = meetingService->GetMeetingChatController();
chatCtrl->SetEvent(new ChatEventListener());
chatCtrl->SendChatTo(L"everyone", L"Hello from bot!");
```